Having bought a rival, a laundromat franchise needs 520 new shop networks cleared for its Claude-based support line, and 90 of its 200 existing entries retired. The one big update was refused.

That edit is 610 changes, since each range added or removed counts as one. The IP allowlist Admin API, a beta that uses the header `admin-ip-allowlist-2026-10-22`, accepts 450 per request and otherwise returns 400 `ip_allowlist_too_many_changes`. The work has to be split:

1. Read the list and choose up to 450 changes, adding ranges before removing the ones they replace.
2. Send the full list with those changes.
3. Repeat from the response until the list matches the target.

Two writes are enough here: 450 additions, then 70 additions with the 90 removals, provided no removal precedes its replacement. Every list saved along the way takes effect, so the script's own address belongs in each one.